**Q: I've shipped plenty of CLI tools. For a Claude Code marketplace command, am I right that "complete" includes the docs, and "tested" means more than the happy path?**

Right on both counts. In the Quality Standards of `marketplace-considerations.md`, a reference in the plugin-dev plugin's command-development skill (anthropics/claude-plugins-official), complete means fully documented with all features working, so documentation is part of the definition. Tested means the slash command works in real environments and its edge cases are handled. The next standard on the list is secure: no vulnerabilities and safe operations. The same reference has a pre-release checklist with matching items, including "Works on macOS", "Works on Linux", "Works on Windows (WSL)", "Edge cases covered", "Documentation complete" and "Security reviewed".